**Claude in channels that include outsiders**

If a channel contains guests or is shared with another company, Claude may or may not respond in it, and the decision belongs to the admin. When responses are allowed, Claude confines itself to that one channel, and no search of the wider workspace is run from it. Both behaviors are part of how Claude Tag handles guest and shared channels, with the choice of whether Claude answers controlled by an admin setting.